`cache_read_input_tokens` in a Claude API response's `usage` counts the input tokens read from the prompt cache. In an agent loop, these reads should account for most of the input. Compare the value with `input_tokens` plus `cache_creation_input_tokens`. When it is small next to that sum, check two things: that prompt caching is engaged, and that the prompt prefix stays the same between requests.